Every Friday, a developer at a veterinary clinic chain tweaks the Claude-powered appointment-notes summarizer to make it cheaper, and nobody can say when the work ends. He has an eval that scores summary quality, so he can run an eval-driven cost-reduction search, which cuts cost at equal-or-better quality and gives each lever its own finish line.

- **Prompt rounds** end when two consecutive variants fail to beat the incumbent (the best configuration so far) beyond the noise band (the eval's run-to-run variation), or at about 3-4 rounds per model.
- **Effort cuts** end inside the noise band.
- **The model×effort walk** across model and effort pairs ("cells") ends when no unprobed cell projects under the incumbent's cost and its extension trigger is quiet.
- **The whole search** ends at the joint confirm of the combined configuration: he ships on a pass and reports the best gated configuration on a fail.